**Q: I'm new to managing Claude Desktop. A colleague mentioned users can import their history, but nobody here sees a banner or an import option. Is it broken?**

It is probably just off, which is the default. Claude Desktop v1.28929.0 (2026-08-11) added two subfields to the `claudeAiImport` managed setting.

`claudeAiImport.enabled` is a boolean that turns history import on. It defaults to `false`, and both the banner and the import actions stay off until you set it to `true`.

`claudeAiImport.bannerBehavior` is an enum that decides when the import banner appears. Its values are `off`, `detect`, and `show`, and the default is `off`, so set it as well if you want a banner.

```json
{
  "claudeAiImport": {
    "enabled": "<boolean>",
    "bannerBehavior": "<off|detect|show>"
  }
}
```